External AI agents and MCP clients can reach Celigo Tools and builder-mode APIs through endpoints that the Celigo platform calls MCP server resources, where MCP stands for Model Context Protocol. Creating such a server, or linking tools or APIs to one, is among the work handled by a dedicated skill in the Celigo plugin for Claude. Its name is building-mcp-servers.